Token counting reaches seven platforms for Claude's Messages API, where it estimates a message's input tokens before sending. Six of them support all models: the Claude API, Amazon Bedrock, Claude Platform on AWS, Claude Models on Google Cloud (Anthropic managed), Claude Models on Google Cloud (Google managed) and Microsoft Foundry. The seventh, Amazon Bedrock (bedrock-runtime), is limited to Claude Opus 4.6, Claude Opus 4.5, Claude Sonnet 4.6 and Claude Haiku 4.5, served through Amazon Bedrock's `CountTokens` API.